**Making many channels share one participation style**

An admin who wants Claude to take part the same way in twenty Slack channels can't rely on the workspace or the organization's Slack defaults to pass that choice down. Each channel needs its own reply mode object, because nothing but the channel's stored value counts, and a channel without one has `null`. The option is labeled "How Claude participates" in claude.ai and is named `reply_mode` in the Claude Tag API, a beta restricted to Claude Enterprise organizations.